**Claude 3.5 Sonnet as judge: what passed**

Claude 3.5 Sonnet served as the judge in the recorded run of the Claude Cookbook guide "Retrieval augmented generation" (July 2, 2024), grading answers generated by Claude 3 Haiku against reference answers. It marked a generated answer correct when the answer kept the substance of the reference. Rephrasing did not count against an answer, and neither did extra detail. Two conditions applied: nothing in the answer could contradict the reference, and no critical information from the reference could be missing.